**Q: I'm new to Claude Code and got "Output blocked by content filtering policy" before Claude had written a single word. Did it even try a second time?**

In that situation it did. When the API's output content filter stops a streaming response before Claude has either finished thinking or started any text or tool call, Claude Code re-sends the request once. That one re-send happens within the retry budget, the allowance of automatic attempts Claude Code makes for a failing request.

If the filter stops the second response too, Claude Code makes no further attempt and shows "Output blocked by content filtering policy". This case doesn't get the up to 10 retries that Claude Code gives many other transient failures.